**Can an EFS role decrypt with the bucket's key outside S3?**

Not the verify, transcripts or review role. In the Terraform setup for a customer-held Amazon S3 bucket under Enterprise Frontier Safeguards (EFS), those roles receive `kms:Decrypt` and `kms:GenerateDataKey` on the bucket's KMS key, but the grant applies only to calls that go through S3. The limit comes from a `StringEquals` condition on `kms:ViaService`, placed in a statement that all three policies name `EncryptAndDecryptThroughS3`. Reviewers can read it in the review-only copy; the customer executes only the file from the **Connect storage** dialog box.